Two engineers at a freight brokerage are each prototyping a quoting agent, one on the Messages API and the other on Managed Agents. Both want Claude to reconsider after every carrier rate lookup, and they are comparing notes on what has to be switched on.

What they want is interleaved thinking, meaning thinking between tool calls. It is a component of adaptive thinking, and its status differs by product:

- **Messages API:** on by default, as part of adaptive thinking.
- **Managed Agents:** always on, because Managed Agents sets adaptive thinking itself.

With a model such as Claude Sonnet 5.6, neither engineer has a separate switch to find. The exceptions are Claude Opus 4.5 and Claude Haiku 4.5, which interleave only with the deprecated extended thinking plus the beta `interleaved-thinking-2025-05-14`.